**Is an unmarked instruction block cached too?**

Yes, when it comes before the marked block. Claude prompt caching stores a prefix, so instructions placed ahead of an equipment manual in the system message of a Messages API request are cached with the manual, while the technician's question, which comes afterward in `messages`, stays uncached. These Python arguments to `client.messages.create(...)` show the layout:

```python
system=[
    {"type": "text", "text": "Answer questions using the manual below."},
    {
        "type": "text",
        "text": "[Full text of the equipment manual]",
        "cache_control": {"type": "ephemeral"},
    },
],
messages=[{"role": "user", "content": "How do I reset the pump?"}],
```

The single `cache_control` breakpoint on the document block covers both blocks.